When debugging an HTTP 400 from the Claude API, a developer whose request declares a second model inside a tool should compare the two models. The one in the tool definition has to rank at or above the top-level model, which is called the executor; pairs that break this rule are rejected with that status. The rule, written advisor >= executor, belongs to the advisor tool, which is in beta.